**How do I stop re-explaining my project's layout and architecture to Claude Code for every new task?**

Give Claude a map in CLAUDE.md, the file that holds persistent project context. Anthropic's guide to the file advises adding a project summary and a high-level directory structure. A simple tree output works, as in the guide's example:

```
main.py
├── logs
│   ├── application.log
├── modules
│   ├── cli.py
│   ├── logging_utils.py
│   ├── media_handler.py
│   ├── player.py
```

Also record your main dependencies, architectural patterns (domain-driven design, microservices or specific frameworks, if you use them) and any non-standard organizational choices. The guide says Claude uses this map to make better decisions about where to find code and where to make changes.